Working in a WSL session in the Code tab of Claude Desktop, Jonas was surprised when Claude stopped to ask before calling a tool from his team's issue tracker connector. He had not seen that prompt before and suspected that his permission mode had been reset.

The prompt traces to his organization, which limits that connector tool to "Needs approval" in claude.ai. Claude Desktop v5.11492.0 (2026-11-12) made local, SSH and WSL Code tab sessions ask before using such a tool, in every permission mode. Scheduled runs were excepted, and the change did not apply to third-party deployments.

Switching modes won't remove the question. Outside Auto and plan mode, though, the prompt can offer "Allow for this session", which Jonas can choose to approve the tool for his current session.